**How do I set the effort level on a Claude Managed Agents agent? I only see a model name in my config.**

Change `model` from a bare string to an object. In Claude Managed Agents, an agent is the persisted, versioned configuration that you create with `POST /v1/agents`, and its `model` field takes either a model ID string or an object. The effort level goes in the object, next to the `id`:

```json
{
  "name": "Code reviewer",
  "model": {"id": "claude-opus-5-6", "effort": "high"}
}
```

This example defines an agent that uses `claude-opus-5-6` at `high` effort. A plain string such as `"model": "claude-opus-5-6"` has no place to carry `effort`, so choosing a level means using the object form.